`workflows: {"type": "enabled"}` is the setting to write in a `multiagent_20261001` block of Claude Managed Agents (beta), together with a `system` prompt line saying when to start a run. Dynamic workflow runs handle work with many pieces, such as cross-checking many sources. Omitting the member leaves them on. The exceptions are agents where workflows are unwanted or cost has to be kept down, which need the explicit off switch. The older `coordinator` type, the only one on Amazon Bedrock, cannot start runs.

```python
"workflows": {"type": "disabled"}
```